**Q: Before I commit, I want a single view of everything Claude touched during a long session in VS Code. Does that exist, and can I trust it to be complete?**

The view exists, but it isn't guaranteed to be complete. In the Claude Code VS Code extension, the Review Session Changes command opens a read-only diff tab of the files Claude edited in the current session. That tab leaves out some files, such as those changed only by shell commands, so don't treat it as a full record of what changed.

Two conditions apply. You need Claude Code v2.1.334 or later, and the command isn't available in terminal mode, where the extension opens the Claude Code CLI instead of the chat panel. The command has no keyboard shortcut.